Before a board meeting, the director of a community food bank wants help writing a summary of the last quarter. The details are scattered across volunteer meeting recordings, a few written plans, and a list of follow-ups, all kept in his team's Tana workspace. He would rather not paste each piece into a chat by hand.

Connecting Tana to Claude addresses this. Tana, listed in the Claude marketplace, holds four kinds of material that its listing names: meeting transcripts, decisions, typed documents and action items. Once Tana is connected, a user can bring that material into any Claude conversation as context. The director adds Tana from its page at claude.com/marketplace/plugins/tana using the Add to Claude button, and the quarter's transcripts, decisions and action items become available to the conversation in which he drafts the summary.